**Controlling where Claude requests go on Agent Platform**

Where a request is routed on Claude Models on Google Cloud (Google managed) depends on a choice made when the SDK client is created: its region value. Passing `"global"` picks the global endpoint, `"us"` or `"eu"` picks a multi-region endpoint, and a single region such as `"us-east5"` picks a regional endpoint. A cURL caller expresses the same choice in two parts of the URL, the host and the `locations` segment. Global, multi-region and regional are the three endpoint types on offer.